On code that reaches Claude through a cloud platform, `/claude-api migrate` adjusts its behavior in two ways. It preserves the model ID format specific to that platform, for example the `anthropic.` prefix on Amazon Bedrock. It also skips changes for features that are unavailable on partner-operated platforms. The `claude-api` Agent Skill, which provides this subcommand for moving to a newer Claude model, calls the step cloud platform detection.